**Reusing a header-rewriting lambda across two Ruby clients**

*This works with `Anthropic::Client.new(api_key: api_key, middleware: send_x_api_key)`. Can I configure `Anthropic::AWSClient` identically? Our proxy reads `x-api-key`.*

```ruby
send_x_api_key = lambda do |req, nxt|
  next nxt.call(req) unless req.headers["authorization"] == "Bearer #{api_key}"
  nxt.call(req.with(headers: {**req.headers.except("authorization"), "x-api-key" => api_key}))
end
```

The lambda is reusable, but the wiring differs. `Anthropic::AWSClient` has no `middleware:` argument, so supply it with each request:

```ruby
request_options: {middleware: send_x_api_key}
```

In the Ruby SDK for Claude API version `2026-10-21`, this client sends its `api_key:` or `ANTHROPIC_AWS_API_KEY` as `Authorization: Bearer <key>`. Include the option on every call that passes through your proxy, so the key is moved to `x-api-key` each time.